**Q: My Minutes Conversation Memory preferences still say Parakeet, so I take it Parakeet is what's transcribing my meetings?**

A: No, Whisper is. Minutes Conversation Memory, the Claude marketplace plugin for local meeting recording, transcribes on-device with sealed local whisper.cpp. Its listing says that retained Parakeet and Apple Speech preferences resolve to Whisper until those helpers support secure byte transport. Your saved preference is retained, but Whisper does the transcription while that condition is unmet. Summarization is a separate matter: Minutes offers optional on-device summarization with Apple Foundation Models on macOS 26+. According to the listing, your audio never leaves the machine.